**Why a bot's post got no answer from Claude**

If a Slack workflow, integration, app, or bot posts in a channel and Claude Tag stays silent, check three things. The post may lack `@Claude`, in which case Claude only takes it in as context. The channel may have **Respond automatically** turned off. Or the channel may be shared with another company through Slack Connect, where such posts are read but not answered. With none of these in play, a top-level bot mention earns a threaded reply. The last two conditions don't block a mention written by a person.